**Q: Each row in Claude Code's Recently blocked list has a short summary of what the action does. I assume that's the classifier's description, so it's safe to approve based on it?**

That assumption is wrong. On the **Recently blocked** tab of `/permissions` in the terminal, where you review actions that Claude Code's auto mode classifier stopped, the row's description was written by Claude or by the tool. Base your decision on the actual command or input instead. Highlight the row and read the command or input displayed below the list before you press `r` to approve it.

The layout differs in screen reader mode: there, every command and input appears before the list.